**Q: Which NDA provisions does triage-nda flag as problematic?**

Anthropic's `triage-nda` skill, found in the legal plugin of the knowledge-work-plugins repository, gives Claude a list of provisions to flag when screening a non-disclosure agreement. An NDA should not contain employee non-solicitation provisions or non-compete provisions. It should not impose exclusivity, meaning it should not restrict either party from entering similar discussions with others. Standstill or similar restrictive provisions are flagged unless the NDA arises in an M&A context. The agreement should not grant any intellectual property rights, so any IP assignment or license is flagged. Audit rights are on the list too, and the skill describes them as unusual in standard NDAs.